The Arcjet plugin for Claude is made up of three kinds of parts. The first is a connector, itself named Arcjet, that connects to `api.arcjet.com`. The second is a group of skills, among them `arcjet` and `integrate-arcjet-guard-claude-agent-sdk-py`. The third is a component named `security-analyst`. All of these appear under "What's included" on the plugin's Claude marketplace listing.